To be safe, the developer of a planetarium's show-planning agent sends an "approved" message ahead of every answer, even for the function that only reports when Jupiter rises. That doubles the requests for simple lookups.

The extra step is unnecessary for calls that Claude Managed Agents has already cleared. Each `agent.custom_tool_use` event, the session's request to run one of the developer's own functions, carries `evaluated_permission`. A value of `"allow"` needs no `user.tool_confirmation`. The TypeScript client runs the function, here through a self-written `callTool`, and answers directly:

```typescript
if (event.type === "agent.custom_tool_use" && event.evaluated_permission === "allow") {
  await client.beta.sessions.events.send(session.id, {
    events: [
      {
        type: "user.custom_tool_result",
        custom_tool_use_id: event.id,
        content: [{ type: "text", text: await callTool(event.name, event.input) }],
      },
    ],
  });
}
```

Confirmations belong to the `"ask"` value. These permissions apply to custom tools from `@anthropic-ai/sdk` 1.19.0 on.